A communications coordinator at a river conservation group is preparing a spring campaign and worries that AI drafts won't sound like the organization. Two areas of the Claude for Nonprofits plugin address this. The "knowing your organization" skills cover a map of where the organization's records live, its voice guide, which teaches Claude how the organization writes, and answers drawn from its AI policy. The marketing skills cover campaign planning, content review and decks. In practice, the coordinator gives Claude the group's context first, then plans a campaign for the team the group has, drafts in its voice, turns a report into a deck, and gets a second read before anything goes out. The plugin is pre-installed for every verified nonprofit.